**Q: When do the actual instructions in my skill get read? What triggers it?**

The trigger is a match between the task and the skill's description. In Agent Skills this step is called activation, the second of three loading stages, between discovery and execution. Before activation, the agent holds only the skill's name and description, which it loaded at startup. Once a task matches that description, the agent reads the full `SKILL.md` instructions into its context. For example, a skill whose description covers presentation formatting has its complete instructions read in when the agent gets a task that matches that description.